`updated_at` isn't reliably updated when Anthropic opens or ends an enforcement action (a restriction or a ban) on a Claude API user profile. The changes show up in `enforcement_status` and `enforcement_actions`, so those two fields are what to track. List your user profiles at regular intervals and compare both fields with the values from the previous run. Anthropic sends no webhook events for these changes.